**Scenario comparison: four Claude deployments, four ways to profile spend**

Cutting Claude API cost starts with a token profile, a picture of where tokens go, because a workload's shape determines which cost levers repay the effort. A list of available levers cannot settle that. The preferred profile is measured with the Usage and Cost Analytics API, whose `/usage` and `/cost` report reads consume no tokens. The fallback is an estimate made by reading the code that builds requests. The route open to a team varies.

**A solo developer on an individual account.** The API's credential depends on organization type and platform, and individual accounts have none. This developer estimates from the request-building code.

**A retailer on Claude Platform on AWS.** Measurement works, but a request returns data for the workspaces of one region only. If the storefront and the back office run in different regions, the retailer queries each and sums the results.

**A Claude Enterprise organization.** Splits by API key, workspace and service tier are not available, so questions about one key, one workspace or the batch share go unanswered by these reports. On a seat-based plan, both endpoints reflect usage credits only.

**A studio calling Claude through Vertex AI.** Traffic on Vertex AI, Amazon Bedrock and Microsoft Foundry is not listed as part of Usage and Cost Analytics, so coverage should not be assumed. The studio first asks whether this traffic shows up in an organization whose usage reports it has a credential for. If it doesn't, the studio builds the profile from the `usage` objects its application logs, or from the cloud platform's own billing view.